**Workshop plan: from a Claude classifier to an integrated ticket router**

*Audience:* developers who support a help desk and want Claude to classify incoming tickets by intent and route them.

**Session 1: Build and evaluate**

Participants open the Claude Console at https://platform.claude.com/dashboard, where they can start building the routing workflow and evaluate it. Those who want more example code, or detailed guidance on evals (tests that measure how well the classifier performs), work from the classification recipe at https://platform.claude.com/cookbook/capabilities-classification-guide.

**Session 2: Place the script in the architecture**

The facilitator asks each group to describe its full ticket routing system and to say where the Claude script belongs. Proper integration depends on making that decision. Anthropic's ticket routing guide offers two arrangements:

- *Push-based.* The support ticket system sends a webhook event, a notification addressed to the routing service, and that event triggers the code.
- *Pull-based.* The code fetches the latest tickets on a given schedule and routes them at pull time.

Each group names the arrangement it expects to use and explains why.

**Session 3: Turn the script into a service**

Some participants assume that only the webhook arrangement needs a service and that a scheduled job can remain a bare script. The facilitator corrects this: both approaches require wrapping the script in a service. Groups close the session by writing down what their service must do. A push-based group describes receiving an event, classifying the intent and routing the ticket. A pull-based group describes retrieving tickets on schedule and routing them.

**Take-home exercise**

Write one paragraph stating where the Claude routing service sits in your system and which side starts the exchange.